`sec-default` is the public source of a guard built into Claude Code. The guard protects what an organization manages from the mods a user installs, where a mod is a plugin of event handlers (hooks) that runs inside Claude Code. The code also serves as a model for writing a mod that enforces policy. It is a complete plugin with its hooks module and tests, located in the `mods` directory of the Claude Code repository at https://github.com/anthropics/claude-code/tree/main/mods/sec-default.